**Will `Model.of(...)` refuse a name that my SDK version doesn't know?**

*I'd assumed the Anthropic Java SDK checks the string against its built-in list, which would make it useless for anything brand new.*

It won't refuse. The `of(String)` factory method accepts any string, and it exists for exactly your case: a model or beta header released after the SDK version you have installed. Every enum-like class in the SDK provides it, because these classes are open instead of closed Java `enum` types.

```java
import com.anthropic.models.beta.AnthropicBeta;
import com.anthropic.models.messages.Model;

Model model = Model.of("some-new-model");
AnthropicBeta beta = AnthropicBeta.of("some-new-beta-2026-01-01");
```

Both strings above are placeholders. Where a typed constant already exists, prefer it, since constants give you auto-complete and deprecation warnings.